Kofi administers build scripts for an agency and wanted to block certain tools when Claude Code runs. His old notes listed tool names like `View` and `LSTool`, and he was unsure they were still right.

Claude Code 0.2.82 addresses both parts. It added support for the `--disallowedTools` flag, which is the option he uses to name tools Claude should not use. The same release renamed tools for consistency: `LSTool` became `LS` and `View` became `Read`, among other renames. Before writing his list, Kofi updates his notes to the new names, so that on 0.2.82 and later he refers to `Read` and `LS` where he used to write `View` and `LSTool`.